To predict what happens to a given Claude Enterprise feature once an organization supplies its own encryption key, ask which of three outcomes applies. Its data may be encrypted with that key, the feature may switch off or work differently, or its data may remain encrypted with Anthropic's key. The last outcome doesn't remove the feature, apart from the retired standalone Claude Design app, and **Settings** offers a way to disable some such features. Anthropic uses this three-way split to describe customer-managed encryption keys, or CMEK.